**I don't want Claude putting other sessions on my screen in Claude Desktop. Can I shut that off?**

Yes, with a deny rule, a permission rule that blocks a tool. In local Code tab sessions on Claude Desktop v8.23656.0 or later, Claude can open another local or SSH session in split view. To stop it from opening sessions on screen, add this to `~/.claude/settings.json` or to your organization's managed settings:

```json
{
  "permissions": {
    "deny": ["mcp__ccd_window__open_session_in"]
  }
}
```

One exception affects where the rule goes. If your organization sets `allowManagedPermissionRulesOnly`, ask your administrator to add the rule to managed settings.